Only about 20% of posts should be the offer, the actual ask, such as "Tune-up slots for July are open" for an HVAC business. Roughly 40% should teach something useful, 30% should show proof through real work and real customers, and 10% should be about people, meaning who the owner is. Proof posts, like a before-and-after of a finished install, are described as underused yet strong performers, so Claude is told to request job photos. This theme mix, meant to avoid an all-promotion calendar, belongs to the social-content-engine skill in Anthropic's Small Business plugin.